An owner who wants timesheets checked before pay goes out, with questionable items flagged and the payroll lined up for their own submission, can hand that job to Claude. The work draws by default on Gusto, Intuit QuickBooks, MYOB, NetSuite, Notion, Xero and Zoho Books. In the Claude Small Business plugin, which needs a Pro, Max, Ultra, Team or Enterprise plan, the skill that does this is called payroll-prep. Describing the job in plain English lets Claude pick it.